Looking something up by either its ID or its name is a common API design, and a Model Context Protocol (MCP) tool can express it with two alternative branches, one requiring a string `id` and one requiring a string `name`:

```json
{ "type": "object", "oneOf": [ { "properties": { "id": { "type": "string" } }, "required": ["id"] }, { "properties": { "name": { "type": "string" } }, "required": ["name"] } ] }
```

This JSON is the tool's argument schema, `inputSchema`, pairing the `oneOf` keyword with the required `type: "object"`. SEP-2106, a Final proposal created on 2026-01-06, permits the pairing; later protocol changes are covered by the current MCP specification and changelog.